Yuki is building an internal dashboard for a media agency. After an administrator changes how Claude Code settings are applied, she wants the screen to show the new state and needs to know which fields to parse.

The Claude API endpoint `POST /v1/organizations/claude_code/managed_settings/configuration` returns a `BetaClaudeCodeManagedSettingsConfiguration` object. A 200 response looks like this:

```json
{
  "mode": {
    "type": "organization"
  },
  "mode_updated_at": "2019-12-27T18:11:19.117Z",
  "rbac_group_order": [
    "rbac_group_012rppKaSVsmTo6NqRDXQXNF"
  ],
  "rbac_group_order_version": "rbac_group_order_version",
  "type": "claude_code_managed_settings_configuration"
}
```

Her dashboard can read `mode`, `mode_updated_at`, `rbac_group_order` and `rbac_group_order_version`, and check that `type` is `"claude_code_managed_settings_configuration"`. The endpoint is part of the Claude Code Managed Settings API, in beta for Claude Enterprise organizations only, so Yuki's requests need the header `anthropic-beta: ce-claude-code-managed-settings-2026-10-06` and an organization-level Admin API key with the `write:claude_code_managed_settings` scope.